**User pipes in the Zoom Video SDK for Linux**

User pipes are Level 4 of the singleton hierarchy that the video-sdk skill of the partner-built Zoom plugin (anthropics/knowledge-work-plugins) lays out for the Zoom Video SDK for Linux. A pipe belongs to one user object, an `IZoomVideoSDKUser`, and an app subscribes to it to get that user's raw video or raw share data. Each user exposes two pipes, and both getters return the same type, `IZoomVideoSDKRawDataPipe*`.

```cpp
IZoomVideoSDKRawDataPipe* videoPipe = user->GetVideoPipe();
IZoomVideoSDKRawDataPipe* sharePipe = user->GetSharePipe();
```